An engineer on an internal tools team is asked to retrieve a given user's archived conversations with Zoom's AI assistant. He needs the exact method, path and operation name to put in his client code.

The Zoom plugin's rest-api reference for the Zoom AI Companion API, `ai-companion.md` in Anthropic's knowledge-work-plugins repository, lists one endpoint, and it does this job:

```
GET /aic/users/{userId}/conversation_archive
```

Its summary reads "Get AI Companion conversation archives." The operation ID, the identifier that the OpenAPI description gives the call, is `GetAICconversationarchives`, and the endpoint falls under the Archive tag. The path goes after the base URL `https://api.zoom.us/v2`, with the user in question filling the `{userId}` placeholder. The reference also advises checking the Zoom API Hub operation page for the exact scopes before implementation.